**No gaps and no repeats when attaching to a Managed Agents session**

Two errors threaten a Python client that joins a Claude Managed Agents session: losing an event emitted between reading the past and subscribing to the present, and counting one event twice. Ordering prevents the first, because the subscription is opened before the history is fetched. A set of already handled IDs prevents the second, and an event enters that set only once `processed_at` is filled in. The beta methods are `sessions.events.stream` and `sessions.events.list`, used this way in the reference loop (Python 3.11+, `anthropic` 2.19.0+).

```python
async with await sessions.events.stream(session.id) as stream:  # first
    async for event in sessions.events.list(session.id):        # second
        ...
    async for event in stream:
        ...
```